**The `modelPicker` setting**

`modelPicker` is a Claude Code setting, added in version 2.1.243, that curates the `/model` picker. It supplies an ordered, labeled list of models. Any id spelling is accepted, including Vertex and Bedrock ids. The list can either be appended to the built-in lineup or replace it.